**`BetaToolRunner` and `run_until_finished`: the two exceptions**

Java's `BetaToolRunner` and Ruby's `run_until_finished` depart from how other Anthropic SDKs finish a tool runner, the beta helper that loops through Claude's tool calls. `BetaToolRunner` comes with no `until_done()` equivalent, so Java code iterates to exhaustion and retains the last `BetaMessage`. `run_until_finished` does exist as a single call, yet its return value is the full set of messages.

```java
BetaMessage finalMessage = null;
for (BetaMessage message : runner) {
    finalMessage = message;
}
```
```ruby
all_messages = runner.run_until_finished
```